An indie developer is making a browser-based trivia game and wants Claude to generate questions. To skip building a backend, he imports the Anthropic TypeScript SDK (`@anthropic-ai/sdk`) straight into the front-end code along with his API key, and finds that it is not enabled there.

This is intended behavior. In the TypeScript SDK, use in web browsers is disabled by default, and the reason is to avoid exposing API credentials. The default is protecting the key he just placed in code that runs in players' browsers.

He can keep the key out of the page by moving the Claude API call to one of the SDK's supported server or edge runtimes, such as Cloudflare Workers, Vercel Edge Runtime, or Node.js 20 LTS or later (non-EOL). The game page then fetches its questions from that service.